Bottlenecks and slowdowns arise when a growing company's structure and engineering practices become inconsistent, and no single tool could cope with the ambiguity of the whole software lifecycle while scaling alongside the organization. That was the diagnosis of Eno Reyes, Co-Founder and CTO of Factory, as quoted in Anthropic's case study on the company. Factory's response was to build Droids, autonomous AI systems meant to navigate large-scale software development.